A property-management company built its tenant assistant on message threads. Conversations about a single repair can stretch over weeks, and the developer would like to condense each one when a ticket changes status.

Choosing the moment in application code is what on-demand compaction does: it is a beta (`compact-2026-09-04`) in which a Messages API request with the `compaction` parameter returns a summary block. It is not available with message threads, so the status-change trigger can't be built that way on a thread.

A thread does have an alternative on certain platforms. On the Claude API, Claude Platform on AWS, and Claude in Microsoft Foundry, a message thread accepts one form of threshold compaction, which compacts at a token threshold. The developer can use that on those platforms, or run the conversation outside threads to summarize on demand.